# Worked example: tracing a scheduled run on Google Cloud (Anthropic managed)

Priya's team has a Managed Agents deployment on Google Cloud (Anthropic managed) that fires on a cron schedule. She wants to know which agent version a recent run used and which schedule slot produced it. Each firing is stored as a deployment run, and the beta List Deployment Runs endpoint returns those records.

She sets `ANTHROPIC_GOOGLE_CLOUD_PROJECT` and `ANTHROPIC_GOOGLE_CLOUD_WORKSPACE_ID`, because this platform takes both values as segments of the URL path. For authentication she has `gcloud` print an access token, and curl sends it as the bearer token:

```bash
curl https://claude.googleapis.com/v1/projects/$ANTHROPIC_GOOGLE_CLOUD_PROJECT/locations/global/workspaces/$ANTHROPIC_GOOGLE_CLOUD_WORKSPACE_ID/invoke/v1/deployment_runs \
    -H 'anthropic-version: 2026-10-21' \
    -H 'anthropic-beta: managed-agents-2026-04-01' \
    -H "Authorization: Bearer $(gcloud auth application-default print-access-token)"
```

She finds the run in the response and looks at two of its fields, shown here with sample values:

```json
{
  "agent": {
    "id": "agent_011CZkYqphY8vELVzwCUpqiQ",
    "type": "agent",
    "version": 1
  },
  "trigger_context": {
    "scheduled_at": "2019-12-27T18:11:19.117Z",
    "type": "schedule"
  }
}
```

The `agent` object settles her first question. It gives the agent's `id`, the type `"agent"` and a `version` that is a number, here 1. Deployments pin an agent and a version, so this reference is always fully resolved.

Her second answer is in `trigger_context`. The type `"schedule"` confirms that the cron schedule fired the run. The date-time `scheduled_at` is the UTC instant at which the cron expression matched in the configured timezone, before jitter is applied. It is separate from `created_at`, which is the time the run record was persisted.